**How to free up context in a long Claude Code session**

When a Claude Code conversation has grown long, summarizing it makes room in the context window. Choose the method by how much of the conversation you want condensed.

*To condense the conversation with `/compact`:*

1. Decide what still matters. Debugging that ended a while ago may be irrelevant, while the change you are making now is not.
2. Type the command with instructions after it:

```
/compact Focus on the --version flag implementation
```

3. Continue working. Claude Code has summarized the conversation, replaced the context with that summary, and deleted the old messages.

Avoid running `/compact` bare. A summary can drop something important and send Claude off course, and the text you add after the command is what shapes the content that survives.

*To condense only one side of a checkpoint:*

A checkpoint is a point in the session that you can revert to, and each prompt you send creates one. Double-tap Escape on an empty prompt to open the rewind menu, then use one of its two summarize options.

- **Summarize from here** condenses everything that came after the checkpoint. Pick it when you wandered into a side conversation and want the space back.
- **Summarize up to here** condenses everything that came before the checkpoint. Pick it when a long setup phase is taking up room and you want the implementation that followed to stay intact.